**Q: My identity provider issues 8-hour JWTs. They're nowhere near expiry when I send them, so Anthropic's Workload Identity Federation should accept them, right?**

Not with default settings. Being unexpired is only one test. Anthropic also computes the incoming JWT's total lifetime, `exp` minus `iat`, and requires it to be no longer than the maximum configured for that issuer. That maximum is 1 hour by default.

An 8-hour token exceeds that default even one second after it was issued, because the calculation uses the issue and expiry times and not the time remaining. You have two fixes: have the provider issue JWTs that live 1 hour or less, or change the maximum, which is configurable for each issuer in the Claude Console.